The "Share" button sits in the upper right corner of a Claude chat and opens a pop out for sharing the conversation. Inside that pop out, the "Copy link" button copies a shareable link to the chat. When "Share" does not appear, the same flow is reachable from the three-dot menu "···" beside the chat's title, where the user selects "Share session" or "Share chat."